**My report counts every chat with `"tags": {}` as "user forgot to tag it." Is that logic sound?**

It overcounts. In the Claude Enterprise Compliance API, `{}` is what an untagged chat has, but it also appears in cases such as these:

- The chat belongs to a project. The field never holds the project's tags, and the chat's own tags come back if the chat moves out of the project.
- The chat was deleted, which you can see from `deleted_at` being set.
- The organization isn't eligible for tags.

Look at `project_id` and `deleted_at` before drawing a conclusion, and note that those three cases are examples and not a complete list. You can skip a `null` check, because `tags` is never `null`.